**Several colleagues working in one Claude project**

Coworkers who want to add documents, start chats, and collaborate in the same Claude workspace need two things: a Team or Enterprise plan, and a classic project rather than one on the new version that is in beta. Given both, the project can be shared with other members of the organization. A project on the beta version has no way to be shared with other members.